Four platforms offer Claude Managed Agents, Anthropic's configurable agent harness for long-running and asynchronous work:

- Claude API
- Amazon Bedrock
- Claude Platform on AWS
- Claude Models on Google Cloud (Anthropic managed)

The status is beta on each one, for every model. On the three platforms other than the Claude API, some features and session behavior differ from what the Claude API provides.